**Briefing for reviewers: sample size and draft status in the clinical-trial-protocol skill**

Specialists asked to review a protocol drafted with the clinical-trial-protocol skill (healthcare plugin, Anthropic's anthropics/healthcare repository) should know where its enrollment number came from. That number is settled in Step 4, Clinical Protocol Operations and Statistics, a stage that confines itself to Sections 8-11 in order to stay within output token limits.

The normal route is an interactive calculation that requires input from the user. A second route applies only when the calculation fails. Claude is then instructed to issue a warning, fall back to a pattern-based approach, and carry on with an enrollment target drawn from similar trials identified in Phase 1, the skill's research stage. The warning states that the sample size needs biostatistician review and validation.

That requirement is not limited to the fallback. The DRAFT disclaimer in the example Step 4 summary, which displays calculated sample size results, also lists biostatistician review and validation of the sample size. The same disclaimer describes the protocol as preliminary and names four more requirements: review of all content by clinical experts, Institutional Review Board (IRB) approval before implementation, FDA Pre-Submission or IND/IDE feedback, and legal/compliance review. IND (Investigational New Drug) is the pathway for drugs, and IDE (Investigational Device Exemption) is the one for devices.

Reviewers can also expect a fixed structure. The Step 4 quality checks call for ten statistical subsections in Section 9, running from 9.4.1 to 9.4.10, and nine adverse event/serious adverse event subsections in Section 8, running from 8.3.1 to 8.3.9.